A museum's developer holds the `roles/claude.admin` role on the project behind an audio-guide script generator. When he clicks **Open Claude Console**, Google stops him without ever asking whether to allow the app.

The museum uses Claude Models on Google Cloud (Anthropic managed), and Google treats its Claude Console as a third-party app. The Google Workspace or Cloud Identity administrator controls a setting named **Unconfigured third-party apps**, found in the Google Admin console at **Security > Access and data control > API controls > Settings**. With any value other than **Allow users to access any third-party apps**, Google can block people instead of showing its consent screen.

The developer can't use the Claude Console until that administrator allows the app, so he takes the request to her. An administrator who restricts Google services might need to allow the Claude Console as well.